Fixed thinking budgets have two statuses on recent Claude models. On Opus 4.6 and Sonnet 4.6, the Claude API's `budget_tokens` field is deprecated. On Opus 4.7+, Sonnet 5+ and Fable / Mythos 5/5.1/5.2, the field is gone and a request that includes it gets a 400 error. For every one of these models, extended thinking should be requested as adaptive thinking, which the Python SDK expresses with this argument to `client.messages.create`:

```python
thinking={"type": "adaptive"}
```